**A shift-long troubleshooting chat that cannot be condensed**

Forklift technicians chat with a repair assistant all shift. Its C# backend asks Claude Opus 5.6 to condense the long history using compaction, a beta Claude API feature in which the model summarizes the conversation. With `MaxTokens` at 4,096, the summary frequently never arrives.

That matches Anthropic's testing: Claude Opus 5.6 wrote longer summaries than Claude Opus 5.5, and at 4,096 it often returned none for a long conversation. The limit needs to be at least 16,000. If effort, the main control for how much the model thinks, is `xhigh` or `max`, the minimum becomes 64,000 and the response should be streamed.

The name varies by SDK: `MaxTokens` in C# and Go, `maxTokens` in Java and PHP, otherwise `max_tokens`. For on-demand compaction the limit goes on the summary request; for compaction at a token threshold it goes on every request that turns compaction on.